Why does every harbor bulletin lack its first two tags? A marina's booking app starts Claude's answer with `<bulletin><headline>`, stores whatever comes back, and then sees its XML parser reject the result.

Starting the `Assistant` turn with your own text is called prefilling. On Claude models that support it, the response continues from the prefilled text and does not repeat it. The complete output is therefore the prefill followed by the response, and the app has to join the two. In plain Python:

```python
prefill = "<bulletin><headline>"
full_output = prefill + response_text  # response_text holds Claude's continuation
```

This step applies only where prefilling works. Claude 4.6 and later models and Claude Mythos Preview do not support prefilling, so on them the marina would control the format with system prompt instructions, or with structured outputs on a model that supports it.